A refactor at a school bus routing company moved Terraform values into shared variables. The next run against the company's agents ended with this message:

```text
Cannot tell whether the resource exists
```

The on-call developer worries that Terraform has lost track of the resource.

It has not. With the Anthropic Terraform provider on Claude Managed Agents on Amazon Bedrock (`platform = "bedrock"`), this error stops a run that reads or deletes a resource, and the resource stays in Terraform state.

Two conditions produce it. In the first, the AWS account does not have Claude Managed Agents in the region set as `aws_region`. In the second, the Amazon Bedrock project named by `workspace_id` does not exist, something the provider does not check on its own. The developer compares both values with those from before the refactor, corrects them and reruns the command. `terraform state rm` is only for a resource that is gone.